How can a planetarium's maintenance agent file practice tickets on some runs and real ones on others, when both tracker accounts share one address?

Claude Managed Agents handles this with workload authorization grants (beta, by request), which let an agent call an MCP server as itself. Create one `wag` credential per account, each in a separate vault, with `aud_tenant` set to that account's identifier on the authorization server. This `ant` CLI call covers `acme-sandbox`:

```bash
ant beta:vaults:credentials create \
  --vault-id vlt_011CZkZDLs7fYzm1hXNPeRjv \
  --display-name Tickets \
  --auth '{type: wag, mcp_server_url: "https://mcp.example.com/mcp", aud_tenant: "acme-sandbox"}'
```

Replace the vault ID and URL with your own, then repeat with a second vault and `acme-prod`. At session creation, reference only the vault for the account you want. A session uses one credential for each server URL, so attaching both vaults doesn't give it both accounts.